**MCP server settings in the console's Claude Code JSON**

`deniedMcpServers`, `disabledMcpjsonServers`, `allowedMcpServers`, and `allowManagedMcpServersOnly` are MCP server settings that Claude Code applies from the JSON on the Enterprise Admin Console's **Claude Code** page. The first three apply when the value is a list. `allowManagedMcpServersOnly` applies when it's `true`, and only when an `allowedMcpServers` list accompanies it:

```json
{
  "allowManagedMcpServersOnly": true,
  "allowedMcpServers": [
    { "serverCommand": ["node", "/opt/example/mcp-server.js"] },
    { "serverUrl": "*" }
  ]
}
```